**Someone told me that Claude Code comes with zero Skills since the Office-type ones are missing. Is it really empty until I write my own?**

That's only half right. Anthropic's pre-built document Skills for PowerPoint, Excel, Word and PDF are indeed unavailable in Claude Code. It isn't empty, though: Claude Code ships with a set of built-in commands and Skills, and the open-source Claude API skill is bundled among them. The full list is at https://code.claude.com/docs/en/commands.

An Agent Skill packages instructions, metadata and optional resources that Claude uses automatically when relevant. Beyond what comes bundled, Claude Code supports custom Skills that you create as directories with a `SKILL.md` file. The four pre-built document Skills are offered on the Claude API and claude.ai.